Proof that the right certificate authority (CA) signed the proxy's stored server certificate is required before anything is revoked on a Claude Enterprise MCP tunnel. The proof is an `OK`; without it, leave every CA unrevoked. On Docker Compose the CA file differs by case: `data/ca.crt` when setup created the CA, or the new `ca.crt` in your current directory when you supplied it. Both use `openssl verify`.

```bash
# CA you supplied, run beside the new ca.crt
sudo cat /path/to/mcp-tunnel/data/tls.crt | openssl verify -no-CApath -no-CAstore -CAfile ca.crt

# CA that setup created, run in the deployment directory
sudo openssl verify -no-CApath -no-CAstore -CAfile data/ca.crt data/tls.crt
```